**Retiring a legacy Claude workspace key always means generating another secret, correct?**

Not always. Of the three replacements for a workspace key, two are something other than a new Developer API key. A workload that has an identity provider should move to Workload Identity Federation, which needs no long-lived key; "Migrate from API keys" on the Workload Identity Federation page covers that move. Code that you run on your own computer should use CLI sign-in, described under "Sign in with the CLI" on the Authentication page. A new personal or service account key is the answer only for other code that falls outside both cases.